Seven indicators, set out in Anthropic's guide to ticket routing, point toward a large language model (LLM) such as Claude instead of traditional machine learning (ML) for a classification task:

1. Labeled training data is limited.
2. The categories are likely to change or evolve over time.
3. Inputs are complex, unstructured text.
4. The classification rules rest on semantic understanding.
5. Classification decisions need explanations.
6. Edge cases and ambiguous tickets need more effective handling.
7. Multilingual support is required without maintaining separate models.